A hobbyist building a voice-controlled dungeon master keeps a design note titled "everything the model is told." It lists his narrator instructions, the campaign notes and the player's last line. After he enabled reasoning before each reply so that combat rulings would hold together, he wondered whether the note was still complete, and whether he needed to write his own instructions explaining how to reason first.

The note is missing one item. While thinking is active, the Claude API adds a system prompt that supports it. Thinking is the feature that lets Claude reason through a problem before it answers, and the supporting prompt comes from the API rather than from his code. His narrator instructions remain his to write. The design note should record that an API-added system prompt is present whenever thinking is active.